Volunteers at a community radio station run a small script that fetches the agent behind their playlist-notes tool. When it fails, they see a full error response and call the developer to ask what it means. He wants them to see the one readable sentence.

Two `ant` CLI flags produce it. `--transform-error error.message` cuts the Claude API's error response down to its `error.message` field, and `--raw-output` prints that field without quotes.

```bash
ant beta:agents retrieve --agent-id "$AGENT_ID" \
  --transform-error error.message --raw-output
```

For an ID that no agent has, the body shrinks to `Agent not found.`, printed on stderr below the line with the method, URL and status. There is one exception to plan for: if the `--transform-error` expression matches nothing, the CLI prints the whole response body, so the script can't assume that the output is always short.